**Q: Desktop extensions are off by default in Claude Desktop on 3P anyway, so writing `isDesktopExtensionEnabled: false` is the same as leaving it out, right?**

No, the two differ for plugins. In a third-party (3P) deployment of Claude Desktop, an unset `isDesktopExtensionEnabled` keeps desktop extensions (`.dxt` and `.mcpb` files) off but does not stop the `.mcpb` bundles that plugins carry. An explicit `false` stops those plugin bundles as well, including the ones in your organization's own plugins.

Hooks are affected indirectly. They still run, but a hook cannot check an action through a server that has been stopped, and by default such an action goes ahead. If your plugins rely on their `.mcpb` bundles, leave the key unset instead of writing `false`. The key exists since version 1.2581.0.